A team lead at an energy company has people doing one-off work all over Claude: Research runs in the browser, Cowork tasks, and coding sessions. None of it sits in a project, and he still needs it charged to the right code.

Chat and session tags in Claude Enterprise handle work outside projects, once an Owner allows the tag on chats and sessions. They work on:

- Chats outside projects on web and desktop, including Research
- Cowork, in the cloud or on the user's computer (but not Cowork scheduled tasks in the cloud)
- Claude Code in the terminal, on the web, in VS Code (2.1.345 or later), in routines, and in the desktop Code tab

For the desktop Code tab, sessions on the user's computer need Claude Desktop 19.9903.0 or later. Claude Code with a project set uses the project's tags instead.